**Do older MCP SEPs that are already Final now have to go back and add conformance tests?**

They do not. SEP-2484, the Model Context Protocol process proposal created on 2026-03-27, is not retroactive. Any SEP that reached `Final` before SEP-2484 took effect carries no obligation to add conformance tests.

The requirement is attached to the `Accepted` to `Final` transition for Standards Track SEPs that change observable protocol behavior, and those earlier SEPs had already made that transition. Contributions are still welcome if you want to write tests for an older SEP. Scenarios that cover existing specification behavior and aren't tied to a new SEP are also welcome in the conformance repository, and they don't need to carry a traceability file.